**Reproducing an SDK call by hand: where the key goes**

To rewrite an SDK call to Claude Managed Agents (beta) as a plain HTTP request, a developer has to decide where to put the API key. Two placements work. Copying the behavior of an Anthropic SDK release that sends API version `2026-10-21` means using a bearer token, because those releases authenticate with the `Authorization` header. The endpoints equally accept the dedicated `x-api-key` header.

```
# what SDK releases sending anthropic-version: 2026-10-21 use
Authorization: Bearer <key>

# also accepted
x-api-key: <key>
```